Snake case is the default for tool names derived from Java classes. When a class is added as a tool through the beta `MessageCreateParams` builder, the Anthropic Java SDK takes its simple name and converts it: `ParseJSON` turns into `parse_json`, and `MyJSONParser` turns into `my_json_parser`. If that result is not the name you want in Claude's tool calls, supply your own. The annotation for this is `@JsonTypeName`, whose value the SDK keeps exactly as written.

```java
@JsonTypeName("read_json")
static class MyJSONParser {

    public String text;
}
```